**Troubleshooting: a long-running Claude agent loses accuracy and nears its token limit**

**Symptom.** An agent built on the Claude API works well for its first turns. Much later it recalls earlier details less reliably, and its requests are approaching the context window limit, the cap on how much text the model can reference while responding.

**Cause 1: history accumulates.** In standard API requests, previous turns are preserved in full. The input of any turn is the entire conversation so far plus the newest user message, and that turn's output is carried into the next input. Developers who know claude.ai may expect old content to roll off, since chat interfaces can manage the window "first in, first out". Standard API requests accumulate instead.

**Cause 2: more than chat text is counted.** Tool results, images and documents inside `messages` all consume the window. So do the system prompt, the tool definitions, and the output of the current turn, extended thinking included.

**Cause 3: context rot.** This is the name for the decline in accuracy and recall as token count rises. A larger window makes room for longer and more complex prompts, but extra context does not automatically produce better answers.

**Fix.** Use server-side compaction, which is the primary context management strategy on Claude Platform for long-running conversations and agentic workflows. Also review what the agent places in context on each turn, because curating that content is as important as the amount of space available.